**Worked example: returning a custom tool result in Claude Managed Agents**

An inventory application runs a Claude Managed Agents session (beta, `anthropic-beta: managed-agents-2026-04-01`) with a custom tool that looks up stock. The conversation begins with a user message. SendEvents takes an object with an `events` array, and the message is one element of it:

```json
{
  "events": [
    {
      "type": "user.message",
      "content": [{ "type": "text", "text": "How many blue mugs are in stock?" }]
    }
  ]
}
```

Once the lookup has finished, the application hands the answer to the session in a `user.custom_tool_result` event:

```json
{
  "type": "user.custom_tool_result",
  "custom_tool_use_id": "sevt_abc123",
  "content": [{ "type": "text", "text": "42 blue mugs" }],
  "is_error": false
}
```

Three fields accompany the type. The `custom_tool_use_id` identifies the tool use being answered, `content` carries the result, and `is_error` is `false` here since the lookup worked.

The send request itself can fail at the HTTP level, and the status explains why:

| Status | `error.type` | Meaning |
|---|---|---|
| 400 | `invalid_request_error` | Badly formed request, or required parameters left out |
| 401 | `authentication_error` | No API key, or an invalid one |
| 403 | `permission_error` | The key is not allowed to perform the operation |
| 404 | `not_found_error` | No such resource |
| 413 | `request_too_large` | Body bigger than the permitted maximum |

If the tool had produced an enormous stock dump and the response were 413, the application would need to send a smaller body.